Video Creation Skills, according to its listing in the Claude plugin marketplace, reviews every video against automated quality gates, which are checks run automatically on the result. The listing also says that the plugin exports its videos as MP4s. Both statements apply to the branded, narrated videos that Claude makes with the plugin, such as tutorials and launch clips.